`schema_version`, `case_id`, `submitted_at` and `determination` are the required fields of a response file, the JSON that answers a Safety Case (an investigation request from Anthropic) in Enterprise Frontier Safeguards (beta). Beyond these, only `policy_categories` and `verdicts` may appear, and any other field makes the file invalid. `schema_version` accepts only the number `1`. `submitted_at` gives the moment you respond, in ISO 8601 with an offset such as `Z`. A file with just the required fields looks like this:

```json
{
  "schema_version": 1,
  "case_id": "rvc_01Hq3Zt8KpWv5NcR2yLbXs7D",
  "submitted_at": "2026-11-25T16:02:10Z",
  "determination": "no_violation"
}
```